Every Monday, a neuroscience postdoc retypes the same summary of his project into a new chat, skims journal alerts by hand, and wonders whether the latest model release is worth switching to.

AI Fluency for Scientists, a Claude Academy course in beta, has him build three things that address these chores. The first is a workspace in which Claude already knows his research, so the repeated explanation stops. The second is an agent that looks for new papers in his field and sends him a report every week. The third is a benchmark of five tasks that shows whether a new model handles his own work better. He leaves the course with these three working tools in hand.